Binary messages, pings, and pongs on the Claude Enterprise MCP tunnel client's WebSocket connection have handling rules when a forward proxy inspects all connections. For `elm.relay.anthropic.com` and `maple.relay.anthropic.com`, the forward proxy must allow binary messages of up to 128 KiB. It must also forward each binary message, each ping, and each pong with no added delay. All calls through the tunnel client share this connection.